"Quote ready" lights up in a moving company's app while the agent is still waiting to hear whether it may proceed with a step. The Python backend treats the first idle notice as the finish line.

In a Claude Managed Agents event stream, `session.status_idle` does not always end the turn. The event carries a `stop_reason`, and its `type` tells the cases apart. When it is `requires_action`, the session is waiting on the client, for example for a decision on a paused tool call, and the loop has to keep streaming. Any other stop reason lets the loop break.

```python
with client.beta.sessions.events.stream(session_id=session.id) as stream:
    for event in stream:
        if event.type == "session.status_idle":
            if event.stop_reason.type != "requires_action":
                break
        elif event.type == "session.status_terminated":
            break
```

The badge should switch on from the inner `break` of the idle branch and stay off during `requires_action`.